Something has to end a wrapped MCP call that never answers, even when the developer gave the MCP client no timeout. On Python and Go self-hosted workers for Claude Managed Agents (beta), the call is cut off at 325 seconds and reported as an error tool result. That cutoff is the worker's tool call limit. It serves as the safety net for hung calls to a wrapped MCP server in those two SDKs.